For an international policy forum on Zoom Events, a junior developer named Karim has to set up audience questions and assign language support for each talk through the API. Since he is creating new items, he expects a permission with `write` in it.

Session polls and session interpreters work differently. The granular OAuth scopes reference in the Zoom plugin of Anthropic's knowledge-work-plugins repository lists "Create or update session polls" under `zoom_events:update:session_poll` and "Create or update session interpreters" under `zoom_events:update:session_interpreter`. These scopes, the per-endpoint permissions, use the `update` action for creation as well as for changes. To see what already exists, Karim lists polls with `zoom_events:read:list_session_polls` and interpreters with `zoom_events:read:list_session_interpreters`. All four scopes are also available with `:admin`. The list scopes are plural, and the update scopes are singular.